**Keeping a root skill and a subdirectory skill with the same name**

A monorepo can hold one `deploy` skill at the repository root and a second one in `apps/web/.claude/skills/`. Claude Code, which treats each folder with a `SKILL.md` of instructions as a skill, keeps both available when their directory names match. Typing the plain name reaches the root copy, while putting the directory path in front reaches only the subdirectory copy, whose description states which directory it covers:

```
/deploy            # root skill
/apps/web:deploy   # nested skill on its own
```

That second form is the directory-qualified name.